Aiko, an operations administrator, is setting up a Slack channel where the facilities team will have Claude check maintenance reports against an inspection checklist. She needs to know what must be in place before the first request.

Document review with Claude Tag has one required connection type for the channel: Knowledge and docs. Google Drive, Notion, and Confluence are examples of tools in this category. A connection is the channel's link to an outside tool that Claude can read from.

This connection is mandatory because both halves of a review come through it. Claude reads the documents being reviewed from these tools, and it reads the checklist or policy they are measured against from them as well. If the facilities team keeps its reports and checklist in Confluence, the channel needs that connection, and an admin can add it if it's missing.